Mock data is what a front-end developer needs today. He is designing a feedback inbox for a note-taking product, and the step where Claude analyzes complaints has not been built yet.

Anthropic's customer-feedback example supplies a realistic shape. Its prompt named three JSON keys: `"sentiment"` (positive/negative/neutral), `"key_issues"` (list) and `"action_items"` (list of dicts with `"team"` and `"task"`). For a complaint about a UI update and premium pricing, Claude returned an object that, shortened, looked like this:

```json
{
  "sentiment": "negative",
  "key_issues": [
    "Poor UI/UX in recent update",
    "Difficulty finding basic features"
  ],
  "action_items": [
    {
      "team": "Product",
      "task": "Conduct usability testing and iterate on UI based on findings"
    }
  ]
}
```

The inbox therefore renders one string, an array of strings and an array of objects. If the finished product needs JSON that follows a schema, structured outputs is the feature for that.